Before writing any integration code, Abdul wants to see real data in his terminal. He supports internal tools at a furniture manufacturer on Claude Enterprise, and he has a plugin's ID plus an Admin API key with the `read:plugins` scope.

One curl command against the Get Plugin endpoint of the Claude Plugins API is enough:

```bash
curl https://api.anthropic.com/v1/organizations/plugins/$PLUGIN_ID \
    -H 'anthropic-version: 2026-10-21' \
    -H "Authorization: Bearer $ANTHROPIC_API_KEY"
```

`PLUGIN_ID` holds the `plugin_`-prefixed ID, and `ANTHROPIC_API_KEY` holds the key, which travels as a bearer token in the `Authorization` header. The `anthropic-version` header is needed because the command omits the optional `anthropic-beta: ce-plugins-2026-09-01` header. A 200 response contains the Plugin as JSON. The Plugins API is not available to Claude Platform (Claude Console) organizations or to organizations with HIPAA readiness enabled.